**Validating on-chain wallets in tres-wallets-upload**

The tres-wallets-upload skill, part of the TRES Finance plugin for Claude Code, onboards wallets into Tres Finance. Step OC-4 of its on-chain flow is the validation stage. The skill tells Claude to run every check and collect errors row by row, without aborting early when a bad row appears.

Three fields are required. `name` and `identifier` (the wallet address) must each be a non-empty string. `parentPlatform`, the network, must be a valid value of the `ParentPlatform` enum as read from the live TRES schema.

A CSV may spell a network in lowercase or mixed case, as in `tezos` or `Ethereum`. Claude is to uppercase such a name and fuzzy-match it to the nearest valid enum value. The change is not made silently: the preview carries a warning banner that notes the normalisation and asks the user to confirm it.

The stage also looks for wallets that Tres already holds. For a batch of 200 wallets or fewer, Claude sends this GraphQL query:

```graphql
{
  internalAccount(identifier_In: ["addr1", "addr2", ...]) {
    results { id name identifier parentPlatform }
  }
}
```

Results are matched to rows through a lookup key that joins the lowercased address and the uppercased network:

```
key = identifier.toLowerCase() + "|" + parentPlatform.toUpperCase()
```

A match becomes a yellow warning reading `"Exists (ID: XXXXX)"`. It is not counted as an error, since the API will update that wallet and will not create a duplicate. When a batch exceeds 200 wallets, the skill has Claude skip this API check and show a note in the preview.